**Question:** We're building live chat that also has to chew through a huge daily ticket backlog on a tight budget. Which Claude model from late 2025 was aimed at that kind of work?

**Answer:** Claude Haiku 4.5, which launched on October 15, 2025. Anthropic described it as ideal for three kinds of use: real-time applications, high-volume processing, and cost-sensitive deployments that require strong reasoning. Your live chat matches the first, the ticket backlog matches the second, and the tight budget matches the third. At launch, Claude Haiku 4.5 was Anthropic's fastest and most intelligent Haiku model, with near-frontier performance. Those superlatives reflect the lineup on October 15, 2025.